**Is `apps-sdk-messages.md` in build-mcp-app just about how the widget sends messages to the server?**

It covers more than that. In the `build-mcp-app` skill of the `mcp-server-dev` plugin, `references/apps-sdk-messages.md` documents the `App` class API, the interface a widget uses inside an MCP app. The messaging it describes runs among three parties, widget ↔ host ↔ server, where the host is the chat application rendering the widget. The file also covers lifecycle and supersession. Members of `App` that appear elsewhere in the skill include `connect()`, `getHostContext()`, `ontoolresult`, `onhostcontextchanged`, `sendMessage`, `updateModelContext` and `callServerTool`.